**Briefing: Braintrust's reported results with Claude**

**Company.** Braintrust runs an AI-powered recruiting platform. Anthropic's case study files it under the recruiting industry as a small company located in North America, using the Claude Platform. Claude serves both sides of its market: clients who want to hire faster and job seekers who want to move their careers forward.

**Job postings.** Half of Braintrust's clients (50%) were using its Claude-powered job description generator. Jobs written with it drew 25% more applicants, a gain that Chief Product Officer Elena Luneva credited to the descriptions being richer.

**Screening.** Talent screens on the platform were 100% AI-powered. They returned results in minutes where the wait had been weeks, and they removed the cap on throughput. Savings stood at over $150K when the case study was written.

**Match quality.** Close to 90% of hires came from matches rated as good or great.

**Job seekers.** Candidates on the Claude-powered platform receive personalized job recommendations along with insights into their standing. With that transparency, they can identify gaps in their skills and connect with mentors to improve their qualifications.

**Reading the numbers.** All of these figures come from Anthropic's case study and describe Braintrust as of that report. Each has its own base: the 50% counts clients, the 25% measures the increase in applicants for jobs that used the generator, and the near-90% figure is a share of hires.